"Quotas for Anthropic Claude models" is the Google Cloud page that covers rate limits and quotas for Claude Models on Google Cloud (Google managed), including how to request a quota increase. Google Cloud manages those limits and also issues your invoice. Its Generative AI pricing page lists the prices, which vary with the endpoint type you call: global, multi-region, or regional.